Beth owns a dog grooming salon with four employees. She has linked her ledger to Claude, but neither her payroll service nor her computer's files. She asks what the monthly close will leave out.

Without a payroll connector (Gusto or QuickBooks Payroll), the month-end-prep skill in Anthropic's Small Business plugin skips Step 5a, the cross-check of payroll actually paid against the ledger. The close packet has no Payroll sheet and the summary says "no payroll connector". The ledger's payroll expense lines still appear in the profit and loss statement, but they are unchecked.

Receipts are handled differently. Without the Desktop connector, which scans a receipts folder, the check is not silently dropped. Claude is told to ask Beth to confirm receipt status for each flagged expense.